**Q: Checking before I train our students: the deadline tool in Claude for Law School Clinics tracks dates, but they still have to work out the dates themselves. Do I have that right?**

Yes. The `/deadlines` command in Anthropic's Claude for Law School Clinics plugin doesn't calculate deadlines from triggering events. The student does the math according to local rules. The command's job is tracking: users add case deadlines, and it provides a rollup across cases. It gives warnings at 14, 7, 3 and 1 days, and it flags deadlines that are overdue. Training should therefore still cover how to compute a due date under the rules that apply locally.